A `fallback` block marks a switch point in a Claude API response when server-side refusal fallbacks (the beta `fallbacks` parameter, used with models such as Claude Fable 5.2) are enabled. `response.content` holds one such block for each model that ran and declined during the turn. In the Python SDK, `block.from_.model` is the model that declined and `block.to.model` is the one that continued.

```python
for block in response.content:
    if block.type == "fallback":
        print(f"{block.from_.model} declined; {block.to.model} continued")
```